Which preparation steps apply to your server depends on the release number in the name of the archive that you installed self-hosted Claude Managed Agents from. With 0.16.0 installed, three sets of changes are yours on the way to 0.20.0: those for 0.18.0, those for 0.17.0, and those for 0.16.0. With 0.17.0 installed, you finish after the second set, leave "From 0.16.0" alone, and go to the step called "Stop running work".